**`*.claudeusercontent.com` and previews in Claude Science**

`*.claudeusercontent.com` is the domain that Claude uses to show previews, including figures and tables in Claude Science (beta). A network, a VPN, or security software can block it, and a preview may then stay blank or refuse to open. There are two ways to respond: ask your IT team to allow `*.claudeusercontent.com`, or try again on another network.